On his first morning with a freshly cloned repository, Kwame typed `claude --worktree feature-auth` to get an isolated copy of the code. Claude Code exited with an error instead of opening a session.

The cause was trust. The `--worktree` flag starts Claude Code in a git worktree, a separate working directory with its own branch. An interactive session started that way requires a directory you have already trusted. Kwame needs to run plain `claude` in the directory once, accept the trust dialog, and then retry:

```bash
claude
claude --worktree feature-auth
```

Non-interactive runs are treated differently. With `claude -p --worktree`, the trust step can be skipped. The exception is a run that also passes `--restricted`: in that case Kwame can't skip it and must accept the trust dialog first.